**Records and oversight in Claude Enterprise**

An organization on Claude Enterprise has several separate tools for keeping, inspecting and moving its data. Each one answers a different question.

How long data is kept is settled by Custom Data Retention Controls. An administrator configures a retention window, which can be as short as 30 days or can be indefinite. Conversations are retained according to the organization's policy.

What happened in the organization is recorded in the audit logs. They track three kinds of events: user activity, conversation events and changes made by admins. An admin who wants to look back at a settings change consults the audit logs.

How widely Claude is used appears in the usage analytics dashboard, which reports on adoption, usage patterns and seat utilization. A seat is a license allocated to a member, so seat utilization shows how much use the purchased licenses get. The dashboard supports rollout planning, and the audit logs support review of events.

Access from software goes through the Compliance API. It gives programmatic access for data loss prevention (DLP), for eDiscovery (the collection of electronic records for legal matters) and for regulatory needs. Conversations can be exported through it, and it provides activity logging for security monitoring alongside the audit logs.

Moving data out in volume is the job of organization data export. Claude Enterprise supports bulk export of an organization's data for three purposes: compliance, migration and backup.